Anthropic's clinical-trial-protocol skill, in the anthropics/healthcare repository, lists four FDA drug and biologics databases and states when Claude should use each. The Orange Book is for finding the Reference Listed Drug (RLD) for generics. The Purple Book covers biologics and biosimilars. Drugs@FDA is for approved drugs, their labels and their reviews, and the NDC Directory is for drug codes. These entries sit in the resource table that the skill uses for drug and biologics regulatory research.